A code migration service logs the ID and version of each agent that touches a repository. Some workers have neither, and the logger throws an exception.

The service uses workflow runs in Claude Managed Agents (beta), where the agent writes a program that runs other agents in session threads. A thread's `agent` field shows which agent it runs, and there are two cases.

For an agent the developer listed in `predefined_agents`, under `workflows` in the `multiagent` block, `agent` contains that agent's `id` and `version`. The thread of a listed subagent shows them as well. For an inline agent, meaning one that the workflow itself defines, `agent` has `type` `inline` and no `id` or `version`.

The logger should check for `type` `inline` before reading those two fields.